**Q: I keep hearing about the Claude Marketplace. What is it, and who is it meant for?**

The Claude Marketplace features Claude-powered tools, and its intended audience is enterprise customers. The tools on offer come from Anthropic's own customers, who have built solutions on Claude. For a buying organization, the draw is financial and administrative: if it already has a spend commitment with Anthropic, it can put some of that commitment toward these solutions. Anthropic describes the purpose as simplifying procurement and consolidating AI spend. An enterprise with an existing commitment starts by talking to its Anthropic account team, while a company hoping to sell there applies as a partner.